"Schedule 3.X lists all Material Contracts." A purchase agreement carrying that representation needs a schedule behind it, one that identifies the contracts that count as material under the agreement's definition and follows the format the agreement calls for. Producing that schedule out of diligence findings is the stated purpose of material-contract-schedule, a skill in the corporate-legal (Corporate Counsel) plugin that Anthropic publishes in its claude-for-legal repository.